To change how deeply Claude Fable 5.2 thinks, how long its responses take, or how much they cost, a developer on the Claude API adjusts one setting: the effort parameter. Thinking can't be disabled on this model, so effort is the way to control its depth. An application that sends several kinds of work to `claude-fable-5-2` should pick an effort level per workload. A request that specifies no level gets the default, `high`.